A data analyst named Tomás has written a small script that his Claude Code plugin launches on his own machine to query a local database. Before sharing it with colleagues, he wonders what he should lock down.

His script is a stdio MCP (Model Context Protocol) server: Claude Code spawns it as a child process from the configured `command` and `args`, and exchanges JSON-RPC messages with it over stdin and stdout. For this type, the server types reference in the plugin-dev toolkit's mcp-integration skill makes four recommendations. Validate command paths. Do not execute commands that a user provides. Limit the server's access to environment variables. Restrict its access to the file system.

Tomás begins with the paths in his entry:

```json
{
  "local-db": {
    "command": "node",
    "args": ["${CLAUDE_PLUGIN_ROOT}/servers/local-db.js", "--db-path", "${CLAUDE_PLUGIN_DATA}/data.db"]
  }
}
```

He then makes sure the script runs no user-supplied commands and narrows which variables and folders it can reach.